**Who creates agents and who runs sessions**

Two jobs are kept apart when Claude Managed Agents is set up the recommended way. Starting sessions is the application's job: Ruby code, for instance, passes a saved agent ID to `client.beta.sessions.create`. Creating or updating the agent and its environment is left to the `ant` command-line tool, which syncs definition files through `ant apply`. The session work in application code is called the data plane, and the create and update work handled by the CLI is called the control plane.